Hema Thanki of Anthropic's product marketing team noticed, while drafting collateral with Claude Tag in Slack, that a truncated thread had skewed the framing of the document, so she pasted in the fuller context. Anthropic's article of August 28, 2026 says that instead of spending hours researching and drafting, she spent her time challenging accuracy, supplying sources, and deciding what information to include, all tasks that required human judgment.